**Briefing: QuickBooks payroll readiness and what the connector can write**

*Subject:* guidance for skills in Anthropic's Small Business plugin, taken from its QuickBooks report traps file.

*The problem.* Trap 7 of the file reports that two payroll tools are answered from different places and can contradict each other. On one company, within the same minute, `qbo_payroll_get_employees` returned `total_count: 50`, while `qbo_payroll_get_company_payroll_readiness` returned `has_employees: false` and `run_payroll_ready: false`. The file does not class this as thin data, since fifty employees came back. It is a separate failure from a payroll source that returns nothing at all, and the plugin's `payroll-prep` skill handles the two cases differently.

*What skills do about it.* A skill reads both calls. The roster comes from the employee list, because that is the call that returned rows. A payroll run is never staged while readiness says not ready, whatever the list shows. The owner hears both answers in a single line, which puts the contradiction on record, and the issue is raised with the connector rather than worked around.

*Where writing is possible.* Payroll is among the things the QuickBooks connector can write. According to the file, its write surface is sales-side only: invoices, estimates, customers, products, payment links, recurring invoices and payroll. No create-bill, create-vendor or create-expense tool exists. For that reason a skill must never offer to enter a bill, create a vendor or record an expense in QuickBooks. It can read those records and stage the work somewhere else.